The mabl MCP server, listed as a plugin in the Claude marketplace for end-to-end testing, includes these analysis and comparison tools:

```
analyze_mabl_failure
analyze_mabl_results
analyze_test_impact
check_release_readiness
compare_mabl_flow_versions
compare_mabl_test_versions
```

Three of the six names begin with analyze, one begins with check, and two begin with compare. The two compare tools name flow versions and test versions respectively.